# Why Claude for Manufacturing defines command-center pages in one file

Claude for Manufacturing is a plugin in the GitHub repository anthropics/claude-plugins-official. It is a reference implementation, not actively maintained, and provided AS IS. Every chain in the plugin carries a `Command center:` line naming the page that a run feeds: Sales, Quality, Operations or Supply Chain. The shared file `command-center.md` sets the shape of those pages once, so that five skills do not each invent their own.

The file was written because the skills had been inventing their own versions, and all of them produced the same contradiction. They used phrases such as "updates open corrective actions," "updates the maintenance panel" and "attaches the NCR and the 8D." Taken literally, each describes a write into an external system. The plugin's binding rule in `artifact-style.md` says otherwise:

> **Microsoft 365 is read-only by default.** Write access is an admin opt-in and Teams has no write path at all. No skill may assume it can post a message or write a file back into M365.

Both statements cannot be true. The read-only rule wins because it is the platform constraint, not a preference.

One kind of publishing stays compatible with that rule. The Operations and Quality pages are live dashboards, as described in `live-dashboard.md`. The first run publishes the dashboard to the user's Claude artifact store, and every later run updates it in place at the same URL. The artifact store is the user's own Claude account. It is not M365 and it is not a system of record, so publishing there does not break the rule.